Hannah administers Claude Enterprise for an architecture firm. A colleague is building a dashboard of Plugin release history and has asked which kind of key to request.

The dashboard calls List Plugin Versions, `GET /v1/organizations/plugins/{plugin_id}/versions` in Anthropic's Plugins API, which accepts these credentials:

- an Admin API key with the `read:plugins` scope,
- an Admin API key with the `read:org_audit` scope, or
- a Compliance Access Key with the `read:compliance_org_data` scope.

The last option carries a condition: the `read:compliance_org_data` scope is accepted only while the Compliance API is enabled. If Hannah hands over a Compliance Access Key and the Compliance API is later turned off, that scope stops being accepted. An Admin API key scoped to `read:plugins` or `read:org_audit` has no such condition. The Plugins API is available to Claude Enterprise organizations only.